**What does a tool call from Claude's code look like in the response?**

*New to programmatic tool calling on the Claude API. How do I recognize a call made by running code?*

Programmatic tool calling means Claude's code in the code execution container (version `code_execution_20260120` or later) invokes your tools. Each such call reaches you as a `tool_use` block with `id`, `name` and `input`, plus a `caller` object:

```json
{
  "type": "tool_use",
  "id": "toolu_abc123",
  "name": "query_database",
  "input": { "sql": "<sql>" },
  "caller": {
    "type": "code_execution_20260120",
    "tool_id": "srvtoolu_xyz789"
  }
}
```

The `caller` field is the sign to look for. Its `type` names a code execution version, and its `tool_id` holds the ID of the code execution that made the call, here `srvtoolu_xyz789`.